No **Connect tokens** section on a tunnel's page in claude.ai? That tunnel to private Model Context Protocol (MCP) servers is a research preview tunnel. The same conclusion follows when the page carries a **Beta** badge or shows **Beta token**. Before such an organization upgrades to MCP tunnels in Claude Enterprise, it has to ask for access. Having the **Tunnels** page already proves nothing about access, because every organization in the claude.ai research preview has it.